A savings figure estimated by reading code has a different origin from one taken from usage logs or from a measurement, and a Claude API cost report shows which applies. Each candidate row names its data source as measured, usage logs or code estimate, and gives its ceiling only in the unit tier which that data can support. Along with the lever and its type, these fields make up the ranked shortlist of `/claude-api cost-optimize`, headed `Lever | Type (free win / tradeoff) | Savings ceiling | Data source (measured / usage logs / code estimate)`.